The owner of a small restaurant group wants menu changes handled by a team of AI specialists: one for dish costing, one for descriptions and one for drink pairings, working through a single dish at a time. The developer recalls that agents handling one item at a time turn dynamic workflows off, and is about to do the same.

That exception is narrower. In a Claude Managed Agents (beta) multiagent session, `workflows: {"type": "disabled"}` is for one agent delegating a single question's reading to copies of itself. A team of helpers or specialists that the user asks for is a team, and it keeps workflows on even when it works on one item at a time.

So the coordinator's `multiagent` block sets `"workflows": {"type": "enabled"}`, and its `system` prompt includes a line saying when to start a workflow run, the mechanism suited to work with many pieces.